**Q: Which button actually completes Linked billing approval, and what does the customer see right before and after it?**

The button is **Link and authorize**, on the last screen of the approval page at `auth.claude.com`. Before clicking it, the person reviews what your app will be able to do, with the spend cap included in that review.

After the click, the browser goes straight back to your app. Anthropic shows no confirmation screen in between, so if you want the customer to see an on-screen success message, build it into the page that they return to. Linked billing is a beta feature of Claude Platform OAuth, so this sequence can change.